Before plugging in his recipe-database tools, Kenji wants proof that every agent on his Claude team really receives the running time. His plan was to scatter print statements through the agent loop.

The Claude Cookbook's multi-agent latency notebook (Python, default model `claude-fable-5-1`) already includes a smoke test, one short run that checks the wiring. It runs the lead-and-helpers team once and then reads back what the run recorded:

```python
result = await run_team(QUESTION, latency_pressure=True)
print_summary(result)
show_first_prompts(result)
show_clock_lines(result)
show_timeline(result)
```

`print_summary` prints the answer and each agent's tool calls. `show_first_prompts` shows what the lead and the first helper were told, with the clock line that followed. `show_clock_lines` lists the clock lines each agent saw. `show_timeline` shows when helpers were spawned, when each reported and when the answer came. The run is a check, not an example task.